By midweek, a consultant named Henrik is close to his Claude usage limit. He works on Opus, likes the judgment it shows on client memos, and reluctantly plans to drop to a smaller model for the rest of the week.

A different change comes first. To use less of the Claude usage limit, the recommended step is to lower effort, the setting that signals how hard the chosen model should work. It is in the model menu next to the send button. Effort affects how many tokens (small units of text) a task uses, so lowering it changes cost while keeping the model's judgment and reasoning intact. Claude takes a quicker, more direct pass. Switching from Opus to a less capable model such as Sonnet changes both cost and capability, and capability is the part Henrik wants to keep.